Disabling a person's account at the identity provider, or signing them out there, opens the response to a lost or stolen device in a Claude Enterprise (claude.ai) organization. The identity provider is the system that the organization's people sign in through, and this step happens before their Claude sessions are ended with the beta Admin API request `POST /v1/organizations/users/{user_id}/sign_out`. Reversing or skipping the order leaves a gap: whoever has the device can sign in to Claude again, using either the identity provider session on that device or the person's mailbox.